**Q: I'm writing IAM policies for Claude Platform on AWS. One role polls for work for our self-hosted sandbox, and another reads the Compliance API Activity Feed. Which actions do they need?**

Each endpoint has its own IAM action:

| Endpoint | Purpose | IAM action |
|---|---|---|
| `GET /v1/environments/{id}/work` | Lists pending work for a self-hosted sandbox | `GetEnvironment` |
| `GET /v1/compliance/activities` | Compliance API Activity Feed | `ListComplianceActivities` |

Grant `GetEnvironment` to the role that polls for sandbox work. Although the endpoint returns a list, `GetEnvironment` is the action that authorizes it. Give `ListComplianceActivities` to the role that reads the feed. The Activity Feed became available on Claude Platform on AWS on June 9, 2026, and the work endpoint followed on June 10, 2026.